**Setting up a two-candidate judge**

A candidate output might contain text that reads like a command, so the system prompt of the model comparing two outputs of a Claude app tells it to regard both as untrusted data rather than instructions. The A and B positions are assigned at random for each case. When neither output deserves the win, the judge may reply `tie` or `both_bad`. Together, these three practices are the defaults for a pairwise judge, the grader used in pairwise blind comparison.